After a podcast research tool on Claude Opus 5.6 moved to the `max` effort level, its requests to shrink long research chats began coming back without a summary. The tool uses on-demand compaction, a Claude API beta (header `compact-2026-09-04`) in which a request with `compaction={"type": "summarize"}` returns a summary block in place of a reply.

The cause is the output limit. `max_tokens` caps the entire summarization call, so any thinking that happens before the summary counts against it, and a call that hits the cap yields no summary. Claude Opus 5.6 writes long summaries and needs at least 16,000. At `xhigh` or `max` effort it needs at least 64,000, and the response should be streamed.

This Python call suits the lower effort levels:

```python
response = client.beta.messages.create(
    model="claude-opus-5-6",
    max_tokens=16000,
    betas=["compact-2026-09-04"],
    messages=history,
    compaction={"type": "summarize"},
)
```